**Q: Our users aren't admins. How do I update the Claude Desktop offline package on their Ubuntu devices without a password prompt?**

Every update needs administrator rights, so schedule it as root. Add your own apt repository to each device's apt sources, then run these commands as root once a day from a systemd timer or your management agent:

```bash
dpkg --configure -a
apt-get update
apt-get install -y --only-upgrade -o DPkg::Lock::Timeout=600 -o APT::Keep-Downloaded-Packages=false claude-desktop
apt-get clean
```

All four commands must run, even when one of them fails. Success doesn't prove that an update happened: when your repository is down, the commands can succeed without installing anything. Monitor the Claude Desktop version that each device actually has.